**Q: What does a record in the ai-governance-legal AI system inventory look like? I need the field names.**

The `/ai-inventory` skill keeps its EU AI Act inventory in YAML, and every record is an item under `systems:`. A record has sixteen fields: `id`, `name`, `owner`, `description`, `status`, `eu_nexus`, `role`, `role_basis`, `tier`, `tier_basis`, `obligations_assessed`, `obligations_note`, `next_review`, `review_trigger`, `created` and `updated`. The two basis fields each hold one sentence explaining the role or tier. The skill's sample record begins like this:

```yaml
systems:
  - id: sys-001
    name: "Resume screening tool"
    owner: "HR / Jamie"
    description: "Filters inbound CVs against job criteria"
    status: in_production
    eu_nexus: true
```